# Review checklist for a retail or logistics landscape deck

Anthropic's anthropics/financial-services repository says that its agents' output is staged for human sign-off. This checklist helps a reviewer compare a retail or logistics deck against what the repository's competitive-analysis skill tells Claude to produce.

**Industry metrics**
- A retail deck uses same-store sales, inventory turns and sales per square foot.
- A logistics deck uses volume, cost per unit, on-time delivery percentage and capacity utilization.

**Target company profile (Step 3)**
- The table shows revenue, growth, gross margin, profitability, customers, retention and market share.
- A multi-segment target also has a segment breakdown with these columns, where YoY means year over year, and corporate costs are noted if applicable:

```
| Segment | Revenue | Rev YoY | Rev % | EBITDA | EBITDA YoY | Margin |
```

**Competitor deep-dives (Step 6)**
- Each competitor has two tables.
- The metrics table lists revenue, growth, gross margin, market cap, profitability, customers, retention and market share.
- The qualitative table describes the business in one sentence, gives 2-3 bullets of strengths and 2-3 bullets of weaknesses, and states current priorities under strategy.

**Moat assessment (Step 9)**
- Every competitor carries a Strong, Moderate or Weak rating on each of four moats, the categories of defensible advantage.
- Network effects are judged on the strength of the user/supplier flywheel and on cross-side versus same-side effects.
- Switching costs are judged on depth of technical integration, contractual lock-in and behavioral habits.
- Scale economies are judged on unit cost advantages at volume and minimum efficient scale.
- Intangible assets are judged on brand, proprietary data, regulatory licenses and patents.